Parcha built a service that extends Claude Agent SDK functionality to any fintech standard operating procedure. Anthropic's customer case study lists four things the system does. It monitors transactions across multiple dimensions, evaluates counterparties through complex decision trees, performs in-depth analysis of businesses and individuals with bank-grade accuracy, and handles varying compliance requirements without rebuilding core systems.